**Q: I was skimming the tool names for Claude's incident.io connector and most are things like list or show. Is there anything for just asking a question, and what else falls outside the usual groups?**

Three question tools are listed for the incident.io connector in the Claude marketplace: `ask`, `ask_incident` and `ask_telemetry`. The first is simply `ask`, while the other two add a subject to the name, incident in one case and telemetry in the other. Two more tools stand apart from the alert, catalog, escalation, follow-up and incident groups: `analysis_start` and `feedback`. That makes five tools outside those groups. The listing presents all five by name, without individual descriptions.